**Q: I'm new to Claude Managed Agents. How do I let my agent fan a big job out to lots of agents, in Python?**

Turn on dynamic workflows, which let the agent write a program that runs many agents in the background. When you define the agent, set `multiagent.type` to `"multiagent_20261001"` and enable `workflows`:

```python
agent = client.beta.agents.create(
    name="Contract Reviewer",
    model="claude-opus-5-6",
    system="You review contracts. When you're asked to review more than a few contracts, start a workflow run.",
    tools=[{"type": "agent_toolset_20260401"}],
    multiagent={"type": "multiagent_20261001", "workflows": {"type": "enabled"}},
)
```

This agent can also delegate tasks directly to subagents, since `subagents` is on by default with this type. For dynamic workflows only, add `"subagents": {"type": "disabled"}` to the `multiagent` block. Managed Agents is in beta, and on Amazon Bedrock the block takes only the `coordinator` type.